Authentication and access are handled differently for Claude on Google Cloud: the first is common, the second is per offering. A developer with access to Claude Models on Google Cloud (Google managed) needs a separate IAM grant for Claude Models on Google Cloud (Anthropic managed), and the reverse also holds. For authenticating, either offering takes Google Cloud credentials, Application Default Credentials included.